Claude Desktop on third-party (3P) keeps a user's conversations and settings on the device itself. Taking chats, tasks, projects and other data to a new device is done in one of two ways: the user exports a zip file and imports it, or an administrator copies the user's folders. Either way, both devices must run the same platform (macOS, Windows or Linux). A copy moves more data than an export does. The data remains on the old device until it is removed, so the old device should be kept until the move is finished.